The Go SDK from Anthropic, a client library for the Claude API, advanced two release stages in spring 2025. It moved from alpha to beta on March 31, 2025. Less than two months later, on May 22, 2025, it moved from beta to its first stable release. Its repository is `https://github.com/anthropics/anthropic-sdk-go`.